**Holding down the token bill of a team of agents**

Token spend in Claude Managed Agents (beta) grows with each agent that takes part in a workflow run, the server's background execution of a phased multi-agent program. When a user asks to keep an agent's cost down, whether in the first request or later in the build, the agent should not start such runs. Saying nothing in the configuration fails to achieve that, since the `multiagent_20261001` type leaves dynamic workflows on. The block must carry this member:

```python
"workflows": {"type": "disabled"}
```

A general description of the job does not count as a request for low cost.